**I handle the numbers for our legal department, and we're thinking about hooking Brightflag up to Claude. What does the plugin have for the money side, like spend, budgets and billing rates?**

Five tools in the Brightflag plugin for Claude are named for spend, budgets or rates:

- `get_matter_spend_and_budget`
- `get_spend_configuration`
- `get_spend_overview`
- `search_cost_center_budgets`
- `search_timekeeper_rates`

Spend appears in the names of the first three. Budgets appear twice, once tied to a matter in `get_matter_spend_and_budget` and once tied to cost centers in `search_cost_center_budgets`. Rates are the subject of `search_timekeeper_rates`. Brightflag is an Enterprise Legal Management platform, and its Claude marketplace listing names spend, alongside matter and vendor data, as something users can interact with inside Claude.